**Placement, trust, and routing for intercepting agent traffic**

Before a proxy can decrypt and modify the HTTPS traffic of a Claude Code or Agent SDK agent, three conditions have to hold. The proxy must be located outside the container that the agent runs in. The agent must accept the proxy's certificates, which means the proxy's CA certificate goes into the agent's trust store. The traffic must also arrive at the proxy, which is arranged by configuring `HTTP_PROXY`/`HTTPS_PROXY`, although some programs bypass those variables. Together these make up the setup of a TLS-terminating proxy.